Size consensus is the method that the pitch-deck skill's `calculation-standards.md` applies when source data holds several estimates of a market's size. The skill is part of the Pitch Agent plugin in Anthropic's anthropics/financial-services repository. The consensus is the full range from minimum to maximum across all sources. In the file's example, five estimates produce a range rounded to the nearest $1bn:

```
Sources: $14.9bn, $18.3bn, $21.1bn, $21.2bn, $22.1bn
Consensus: $15-22bn (rounded to nearest $1bn)
```